**How do I stop getting `unavailable` from cache diagnostics?**

*Our agent on the Claude API switches `tool_choice` on some turns. I figured only prompt text mattered for this.*

Request settings matter too. Cache diagnostics returns the miss reason `unavailable` when it has no diagnostic information for a request, and a difference in a prompt-affecting parameter such as `tool_choice` is one case that produces it.

Keep these constant for the lifetime of a cached conversation: `tool_choice`, `thinking`, `context_management`, `output_config`, `output_format` and the set of active `anthropic-beta` headers. For your agent, that means choosing one `tool_choice` value and sending it on every turn. If `unavailable` persists after that, fall back on the manual troubleshooting checks for prompt caching.